When a request to Claude's Messages API reads less from the prompt cache than expected, the response can say what broke the match with an earlier request. The earlier request is the one that `diagnostics.previous_message_id` names, and the explanation arrives in `diagnostics.cache_miss_reason`. Four of its types point to what differs (`model_changed`, `system_changed`, `tools_changed`, `messages_changed`), and the remaining two are `previous_message_not_found` and `unavailable`. The whole `diagnostics` object is `null` if the request did not supply `diagnostics`, or if it did and no cache divergence was detected.